# Conversations that Claude Tag's channel switches handle differently

An organization can limit Claude Tag, the Claude app for Slack, by turning off **Respond in all channels** on the **Slack** page under **Claude's access > Channels** and enabling individual channels. These are the per-scope switches, where a scope is a channel, a workspace, or the organization. Several kinds of Slack conversation follow their own rules.

One-to-one direct messages lie outside the switches. A member who has connected a Claude account can still message Claude privately after every channel is off, until an admin turns off the **Allow direct messages** toggle. Direct messages from members with no connected Claude account have a separate control.

Group DMs behave in the opposite way. The **Enable Claude Tag** switch does cover them, so Claude doesn't answer in a workspace's group DMs while the switch covering that workspace is off. A group DM also can't be picked as a chosen channel.

Channels that include a Slack guest need a second setting, because Claude is off in them by default. Besides the channel's switch, an admin sets **How should Claude work in channels with guests** to **Full access** or **Channel only** on the **Advanced** tab of the channel's page.

Shared channels come in two kinds. A Slack Connect channel is shared with another company, and it can be chosen provided that the same guest setting is **Channel only** or **Full access**. A channel shared across workspaces within a Slack Enterprise Grid can't be chosen at all, because its Claude Tag settings come only from the **Slack** page.